Finding a workspace on a telemetry destination's list in the Claude API does not by itself show that the destination covers it. With an `exclude` list, the destination covers every workspace except the listed one. With an `include` list, the listed workspace is covered. In both cases the list entry is represented by the same beta object type, `BetaTelemetryDestinationWorkspace`.